Financial risks and macroeconomic risks are two of the four risk categories in Task 1 (Company Research) of Anthropic's initiating-coverage skill, from the financial-services repository. The financial list consists of profitability timeline, funding requirements, debt levels and covenants, and cash burn rate if the company is unprofitable. The macroeconomic list consists of economic sensitivity (cyclical vs. defensive), interest rate sensitivity, foreign exchange exposure, and geopolitical factors.